**Scoping smart reports by group**

Groups are one way to scope a Claude Enterprise smart report, an analysis of how a team uses Claude. You can filter reports by groups that use role-based permissions. There are two ways to get these groups: create them manually in Organization settings > Groups, or sync them from your identity provider (IdP) if your organization uses SCIM directory sync.